Each question to a bike-shop repair chatbot is sent to Claude Opus 5 along with the same long service manual, and the developer pays the full $5 per million input tokens (MTok) for it every time.

Prompt caching fits this pattern: the repeated content is written to a cache and then read back at a lower price. On Claude Opus 5 the rates are:

- 5-minute cache write: $6.25 / MTok
- 1-hour cache write: $10 / MTok
- Cache read: $0.50 / MTok

Both writes cost more than ordinary input, and the savings come from the reads. These rates are specific to Claude Opus 5, since cache read pricing differs by model.

There is also a size condition. The minimum cacheable prompt length on Claude Opus 5 is 512 tokens. The manual clears it easily, while a 300-token greeting alone would not.